Seven is the lowest model count among the platforms that support the beta browser and computer use SDK toolsets, the Python and TypeScript classes through which Claude controls a browser or desktop. It consists of three Opus models (Claude Opus 5.5, 5 and 4.8), three Sonnet models (Claude Sonnet 5.6, 5.5 and 5) and Claude Haiku 5.5, all reached through the Messages API. The platform with this list is Microsoft Foundry (hosted on Azure).